A Bundle credential update that carries a new secret takes effect within about a minute. After the request to the Claude Tag API (beta, Claude Enterprise organizations only), Claude Tag begins using the new secret for Claude's calls to the outside service, and this includes work that Claude had already started. Leave the previous secret valid at the service for a few minutes after the update, and revoke it once that time has passed.